**RBAC-managed settings in Claude Enterprise**

Role-based access control (RBAC) in Claude Enterprise works on two levels. For any setting that RBAC manages, a member gets access to the capability only when the organization-level setting and the role setting are both on. Before creating custom roles, an admin should open Organization settings and check which capabilities members can currently access, because a role can't grant a feature that is off for the organization.